# Worked Example: Timing the First Token With the Anthropic Python SDK

How much does speculative prompt caching (warming the prompt cache while the user types) help? Answering that needs a measurement of time to first token, the gap between sending a request and seeing text come back. The Claude Cookbook demo measures it by streaming with an `AsyncAnthropic` client:

```python
start_time = time.time()
first_token_time = None
async with client.messages.stream(
    messages=[cached_message],
    model="claude-sonnet-5-5",
    system="You are an expert systems programmer helping analyze database internals.",
    max_tokens=4096,
) as stream:
    async for text in stream.text_stream:
        if first_token_time is None and text.strip():
            first_token_time = time.time() - start_time
            break
    response = await stream.get_final_message()
total_time = time.time() - start_time
```

`cached_message` is the user message holding the cached context plus the question. The loop stops at the first chunk that is not empty, and `get_final_message()` then delivers the complete response along with its `usage` statistics.

The demo, published May 15, 2025, asked "What is the purpose of the BtShared structure?" over about 150k tokens of SQLite b-tree code, once without warming and once with it.

Without warming, the first token took 20.87 seconds and the whole response 28.32 seconds. Usage showed 151,629 `cache_creation_input_tokens` and 0 `cache_read_input_tokens`.

With warming, the first token arrived in 1.94 seconds and the response finished in 8.40 seconds. Usage flipped to 151,629 `cache_read_input_tokens` and 0 `cache_creation_input_tokens`, which confirms the cache hit.

The percentages follow from (standard − speculative) / standard: 18.93 seconds saved on the first token is a 90.7% improvement, and 19.92 seconds saved overall is a 70.4% improvement.